`cowork_remote` is the `product_surface` of Cowork sessions in the cloud, including those that ran in the Claude in Chrome side panel. Nothing on such a session, or on a chat, flags it as a Claude in Chrome conversation. A Claude Enterprise organization exporting the extension's conversations through the Compliance API must therefore retrieve every `cowork_remote` session and every chat. It should keep both even when they seem to overlap, as a chat can continue in a remote session and either may hold content the other lacks.